The Zoom remote MCP (Model Context Protocol) server is consumed over Streamable HTTP/SSE, according to the "APIs vs MCP Routing" guide in the partner-built Zoom plugin for Claude. The guide names Claude and VS Code MCP-capable tooling among the typical supported clients. It adds that a local stdio mode may be available depending on client setup, but remote Zoom MCP routing assumes HTTP/SSE transport.